**The `/oauth2/<auth-server-id>` path in `issuer_url`**

`/oauth2/<auth-server-id>` is the part of an Okta issuer URL that names a custom authorization server, and Anthropic's federation issuer needs it in `issuer_url`. A mismatch in `issuer_url` is the most common Okta-side reason that a Workload Identity Federation exchange for the Claude API fails. A correct issuer looks like this:

```json
{
  "name": "okta-prod",
  "issuer_url": "https://acme.okta.com/oauth2/aus1a2b3c4d5e6f7g8h9",
  "jwks": { "type": "discovery" }
}
```

The built-in default server uses `/oauth2/default`. The Okta org authorization server, which has no server ID in its path, cannot be used.